The GitHub token that Dana's migration agent uses has been replaced, yet a Claude Managed Agents session is still running with the old one attached to its repository. Her plan so far is to abandon the session and start over with the fresh credential.

The Claude API offers a direct way to hand the session the new token. Update Session Resource, a beta endpoint at `POST /v1/sessions/{session_id}/resources/{resource_id}`, rotates a session resource's authorization token. Dana sends the replacement value in the body:

```json
{
  "authorization_token": "ghp_exampletoken"
}
```

One limit applies: currently only `github_repository` resources support token rotation. Dana's resource is a GitHub repository, so it qualifies. A file or a memory store attached to the same session does not currently support rotation.